**Q: I'd like one script to have Claude Code draw up a plan and a second script to execute it later. Doesn't each headless run forget everything?**

You can carry the session over. In Claude Code headless mode (`claude -p`, the one-shot mode with no interactive UI), the JSON output includes a `session_id`. Capture it from the first run and give it to `--resume` later, and the session continues with full context.

If the first script saved its JSON output to `/tmp/plan.json`, the second can run:

```bash
claude --resume "$(jq -r .session_id /tmp/plan.json)"
```

The `jq` call extracts the ID. This lets you split multi-step automation across commands, and a planning pass followed by an execution pass is a case where it is handy.